**String or array for `fallbacks`?**

*Seen `fallbacks: "default"` in one repo, a list of objects in another. Which is valid?*

Both are valid forms of the Claude API's beta `fallbacks` parameter for server-side refusal fallbacks, but they accept different beta values.

| Form | Example | Beta value |
|---|---|---|
| Array | `[{ model: "claude-opus-4-8" }]` | `server-side-fallback-2026-06-01` or `server-side-fallback-2026-07-01` |
| Scalar | `"default"` | `server-side-fallback-2026-07-01` |

The scalar form needs the July value, so if you copy `"default"` into a request that still carries the June value, update that value as well. Those two strings are the only accepted ones: a `server-side-fallback-*` value with any other date makes the request fail with a 400 error. In the TypeScript SDK, the value goes in the `betas` array of `client.beta.messages.create`.